A support engineer named Farah asks her team's document assistant what a file says and gets no useful answer. She wants to know which steps lie between question and reply so she can check each one.

The assistant uses Claude with a Model Context Protocol (MCP) client, the bridge between application code and an MCP server. The Claude Academy course on Claude with Google Cloud's Vertex AI tests this flow by asking "What is the contents of the report.pdf document?", which should go as follows:

1. The application sends the list of available tools to Claude.
2. Claude decides to use the example's `read_doc_contents` tool.
3. The MCP client calls that tool on the MCP server.
4. The server returns the document contents.
5. Claude responds with the information.

Claude chooses the tool, and the client makes the call. Farah can check the steps in that order.